Global Premier is one of the three tiers in the Claude Service partners directory on claude.com, the others being Preferred and Select. The partners shown under the heading "Global Premier partners" include Accenture, Bain & Company, Boston Consulting Group, Capgemini, Cognizant and Deloitte. The directory presents its partners as certified experts who help organizations roll Claude out.